**I want a history of our service accounts: when each was made, changed, retired. What event names am I after in Claude's compliance API?**

Three activity types in `GET /v1/compliance/activities` cover that lifecycle: `platform_service_account_created`, `platform_service_account_updated` and `platform_service_account_archived`. Each one includes `service_account_id`, the account's tagged ID (for example "svac_..."), so you can group events per account. Request just these types with the `activity_types[]` filter, which can't be combined with `exclude_activity_types[]`:

```
GET /v1/compliance/activities?activity_types[]=platform_service_account_created&activity_types[]=platform_service_account_updated&activity_types[]=platform_service_account_archived
```

Keep paging until `has_more` is `false`, since a page can hold fewer than `limit` activities while more remain.